**`--method tools/call` in the MCP Inspector CLI**

`--method tools/call` makes the MCP Inspector's CLI client (selected with `--cli`) call a tool on a Model Context Protocol (MCP) server. In the example, the target is a remote server at `https://api.example.com/mcp` reached with `--transport http`. `--tool-name get_weather` picks the tool, `--tool-arg city=Boston` supplies its argument, and `--format json` asks for JSON output, which is piped into jq to extract `.result`.

```bash
npx @modelcontextprotocol/inspector --cli https://api.example.com/mcp --transport http \
  --method tools/call --tool-name get_weather --tool-arg city=Boston --format json | jq .result
```